**Q: I've worked with plenty of REST APIs but never this corner of Zoom's. Which calls create, change and remove a legal hold matter in Team Chat, and how do I see the existing ones?**

The Zoom Team Chat API splits these four jobs across two paths, according to the Team Chat reference in the partner-built Zoom plugin for Claude. Listing and adding use the collection path, while updating and deleting use the path that carries a `{matterId}`:

```
GET    /chat/legalhold/matters             listLegalHoldMatters
POST   /chat/legalhold/matters             addLegalHoldMatter
PATCH  /chat/legalhold/matters/{matterId}  updateLegalHoldMatter
DELETE /chat/legalhold/matters/{matterId}  deleteLegalHoldMatters
```

The names on the right are operation IDs. An update is a `PATCH`. The delete operation is worded in the plural, "Delete legal hold matters", with the ID `deleteLegalHoldMatters`, although its path includes a single `{matterId}` placeholder.